# Decision guide: fewer permission prompts in Claude Code

Claude Code has several ways to reduce how often it stops to ask permission for an action. Choose by what you want to keep control of.

**You want a list that the team can audit.** Run `/permissions` to pre-allow common safe commands, and check the result into `.claude/settings.json`. Full wildcard syntax works, as in `"Bash(bun run *)"` or `"Edit(/docs/**)"`. This is the recommended alternative to skipping permissions entirely.

**You want Claude to decide for you.** Use auto mode. Classifiers evaluate every action before it runs, approve the safe operations automatically and still flag the risky ones. Shift+Tab switches permission modes at any point in a session.

**You want isolation as well as fewer prompts.** Run `/sandbox` to opt into the open-source sandbox runtime, which runs on your machine and supports both file and network isolation. Its modes are Sandbox BashTool with auto-allow, Sandbox BashTool with regular permissions, and No sandbox. Sandboxing is off by default, and your organization's policy may disable it.

**You want the prompts sent somewhere else.** A hook runs logic deterministically at a point in the agent lifecycle. A hook on the `PermissionRequest` event can route prompts to Slack, WhatsApp or Opus for review. In the Opus pattern, the model scans requests for attacks and auto-approves the safe ones.

**You have a long task in a sandboxed environment.** The flags `--permission-mode=dontAsk` and `--dangerously-skip-permissions` avoid permission blocks. That advice covers sandboxed environments specifically, so it is not a general replacement for an allowlist built with `/permissions`.